`Not logged in` was what a stopped Claude Code background session could report on waking if it had authenticated through a gateway with `ANTHROPIC_AUTH_TOKEN`. Version 2.1.211 let such a session pick up on the gateway again. The wake-up had to be an attach or a reply made from the session's own directory, and the conditions matched those for a newly dispatched session. The fix was to forward once more the shell's gateway `ANTHROPIC_BASE_URL`.